The owner of a small bakery uses Claude Pro to plan menus and answered a set of research questions in June 2026. He tells his partner that the answers probably just end up in a published report and serve no other purpose.

That guess is too narrow. He completed a session of Anthropic Interviewer, the research survey tool that runs on Claude Free, Pro and Max. For sessions completed on or after March 23, 2026, Anthropic may use a participant's responses for research and improvements, in addition to any publication of aggregated or de-identified research summaries. The same holds for account information, which may also be used for research and improvements. An accurate account for his partner is that both what he said and his account information may be put to these uses.